The Datasite plugin for Claude handles five kinds of work in a Datasite virtual data room, the workspace used for mergers and acquisitions deals. Users can set up folder structures, invite users, search documents, track buyer Q&A (questions and answers) and audit data room readiness. According to its Claude marketplace listing, all of these are done through natural language.